Post-meeting follow-up in the outreach-composer skill of Anthropic's Small Business plugin is a sequence of 2 messages over 10 days. The first goes out the same day as the meeting and covers what was agreed, what happens next, and who does what, within a 100-word ceiling. The second comes on day +7 and states the specific next step, if nothing has moved, in up to 50 words. The skill holds that same-day timing matters more than polish. If a proposal was promised, the sequence hands off to the `proposal-builder` skill rather than trying to cover it.